A backend engineer named Tomás wrote a machine-wide security checklist months ago. His new team's repository ships its own checklist, and he wonders whether one now replaces the other. He has started copying his lines into the team's file just in case.

The copying is unnecessary. Claude Code's security-guidance plugin, which reviews the code Claude writes for vulnerabilities, loads its rule files from every location that exists and concatenates them. His user file at `~/.claude/claude-security-guidance.md`, the project's `.claude/claude-security-guidance.md`, and a personal `.claude/claude-security-guidance.local.md` all reach the model-backed reviews together as additional context.

Size is the thing to watch. The guidance has a combined cap of 8 KB across the locations, so duplicated lines use up shared room. The content is also additive only: a rule telling the reviewer to ignore a vulnerability class does not suppress those findings.